Broadcasting in the Zoom Video SDK for Windows is split in two: `getBroadcastStreamingController()` offers `startBroadcast()` and `stopBroadcast()`, and `getBroadcastStreamingViewer()` offers `joinBroadcast(channelId)`. Sub-sessions use `createSubSession(name)`, `joinSubSession(id)`, `leaveSubSession()` and `getSubSessionList()` via `getSubSessionHelper()`. An incoming live stream is bound, unbound or started by `streamKeyId` through `getIncomingLiveStreamHelper()`. Real-time media streams start and stop with `startRealTimeMediaStream()` and `stopRealTimeMediaStream()` on the `IZoomVideoSDKRTMSHelper*` from `getRealTimeMediaStreamsHelper()`. Add `getNetworkType()` from `getNetworkConnectionHelper()` and `callCRCDevice(address, protocol)` from `getCRCHelper()`, and you have what the Zoom plugin in knowledge-work-plugins calls the Level 1 advanced helpers.